**Q: I assumed that if I never mention my name, the rebalance memo in Claude for Financial Advisors is supposed to work out who the advisor is and fill it in. Is that how the template is written?**

No. The Rebalance Rationale Memo template in Anthropic's Claude for Financial Advisors plugin tells Claude to fill in the advisor's name only as the advisor gave it. The Advisor field in the header reads:

```
**Advisor:** [name, only as the advisor gave it — otherwise leave this bracket for them]
```

If you have supplied your name, it goes into the memo in the form you gave. If you haven't, the instruction is to leave the bracket in place so that you complete it yourself.